**Q: Some Slack events for our Claude Code agents come back with `slack_channel_id: ""`. Is that bad data I should filter out?**

Keep those records, because the empty value has a meaning. In the Claude Compliance API (`GET /v1/compliance/activities`), an empty `slack_channel_id` means the activity covers the entire Slack workspace rather than a single channel:

- On `ccr_agent_slack_access_scope_created`, the grant of additional access covers the whole workspace.
- On `ccr_agent_slack_access_scope_deleted`, the revoked grant covered the whole workspace.
- On `ccr_agent_slack_binding_created`, the agent was assigned to the whole workspace as its dedicated agent.

In each case `slack_team_id` (for example `"T01ABC..."`) identifies the workspace. Dropping these records would hide every workspace-wide grant, revocation and assignment, so treat the empty string as its own "entire workspace" case.